Environment variable credentials and deployments for Managed Agents became part of the API coverage of Anthropic's command-line tool on 2026-06-09. Two releases of the anthropics/anthropic-cli project share that date, and these features belong to the later-numbered one, `ant` CLI 1.12.0. The other release, 1.11.0, added `claude-mythos-5` and `claude-fable-5`.